Every morning Marcus, a park permits clerk, gets a window in Claude Desktop asking **Apply settings from your organization?** Unsure what it is, he closes it, and the app quits.

Claude Desktop shows this window after Claude for Government sign-in, or at every launch, under a specific condition: the bootstrap address, which tells the app where to reach Claude for Government, was entered in the app or set per user (for example under `HKEY_CURRENT_USER` on Windows), and the user has not yet clicked **Allow**. Dismissing the window can quit the app.

Marcus needs to answer the prompt instead of closing it. He looks at the address in the window first. If it is on the agency's Claude for Government host, he clicks **Allow**. If it is not on that host, his administrator should check the bootstrap address configured on that device.